**I work in accounting, not engineering. One axis in Anthropic's Claude cost guide reads "notional USD". Would those dollars match a bill somebody received?**

Not necessarily, because they weren't read from a bill. On a chart with the "notional USD" label, Anthropic took the token counts of each request and multiplied them by the stated rates. Tokens are the units of text that the Claude API prices, per million. The amount shown is the outcome of that calculation, and it isn't an invoice figure.

As for the rates, "Optimizing for cost and intelligence" uses the USD list prices in effect when each benchmark ran, unless it notes something different. Describe such a number as a computed cost.